A dating app offers Claude-drafted profile bios. In the eval, the newest prompt beats the baseline on most cases, yet a designer scrolling through the results sees that nearly every bio opens with a joke about coffee and ends with a question.

This is mode collapse: all outputs converging on one style. A pairwise judge, which compares two outputs for one case at a time, structurally cannot see it, because each bio can individually score better than its baseline counterpart while the set as a whole becomes uniform. When collapse is a risk for a Claude app, the pairwise judge should be paired with a programmatic or set-level diversity metric that looks across cases. One simple programmatic option for these bios is the share of distinct openings:

```python
openings = {" ".join(bio.split()[:3]).lower() for bio in bios}
diversity = len(openings) / len(bios)
```